A developer building automation scripts on a Mac keeps Claude Code's commands inside the sandbox. One task has to send Apple Events, and he has been running those commands by hand in a separate terminal because he wanted them to stay out of Claude's sandboxed runs until there was a supported way.

Claude Code 2.1.181 (June 17, 2026) added the setting `sandbox.allowAppleEvents`. It lets sandboxed commands send Apple Events on macOS. The setting is opt-in, so he has to enable it deliberately; updating Claude Code alone doesn't turn it on.

It concerns macOS only. After confirming with `claude --version` that he is on 2.1.181 or newer and opting in to `sandbox.allowAppleEvents`, he can let the sandboxed commands in his Claude Code session send those events.